**Q: We deploy the Claude Enterprise MCP tunnel stack through Argo CD, and our install isn't called `mcp-tunnel`. Which maintenance commands apply to us?**

Follow the Helm instructions wherever Argo CD has none of its own. The same rule holds for `kubectl apply` installs, including Kustomize.

Unless a step says otherwise, Helm commands use `values.yaml` and the name `mcp-tunnel`. An install with another name uses that name in place of `mcp-tunnel` in each step and command. For an install named `mcp-east`, the server certificate expiry check becomes:

```bash
kubectl -n mcp-east get secret mcp-east -o jsonpath='{.data.tls\.crt}' | base64 -d |
  openssl x509 -noout -enddate
```

One exception affects `kubectl apply` installs: they use your own server certificate, so they skip the renewal check and renew it themselves.